**Node, `ws` package, Zoom events. Keep-alive code?**

The `setup-zoom-websockets` skill in the Zoom plugin for Claude gives this keep-alive pattern, which pings every 30 seconds:

```javascript
// Send ping every 30 seconds
setInterval(() => {
  if (ws.readyState === WebSocket.OPEN) {
    ws.ping();
  }
}, 30000);
```

Here `ws` is your connected Zoom WebSocket and `WebSocket` is the class loaded with `require('ws')`. The interval of `30000` is in milliseconds. Before each ping, the code compares `ws.readyState` with `WebSocket.OPEN`, so `ws.ping()` is called only while the socket is open. The skill includes this heartbeat because, it says, Zoom will close idle WebSocket connections.